A ski resort's engineer has finished installing the software that should let staff ask Claude about lift-maintenance records kept on an internal server. She wonders whether she can sign off alone.

The check takes two roles. Her setup is an MCP tunnel in Claude Enterprise, deployed with Docker Compose on a Linux host. First, a member of the organization signs in to the connector in claude.ai and asks Claude to use one of its tools. Second, she reads the log of `mcp-proxy`, the tunnel stack's proxy, within 2 minutes of that call:

```bash
docker compose logs --since 2m mcp-proxy | grep "request completed"
```

The `status` on the connector's line is the MCP server's response, and `200` or `202` at the time of the request means the tunnel works. Only this tool call proves that the domain and the certificate are correct.